**Q: Someone mentioned "AI Force" in a meeting about HCLTech and Claude, and I nodded along without knowing what it was. Can you explain?**

AI Force is the platform HCLTech uses to run IT services for its clients. It is how HCLTech delivers IT support, code remediation, and digital employee services for the enterprises it serves. The name comes up with Claude because of the partnership Anthropic announced on October 21, 2026, which said HCLTech would integrate Claude and Claude Code into AI Force. The platform was one of three places where HCLTech was bringing Claude into its business, along with HCLSoftware products and a dedicated Anthropic Business Unit and Center of Excellence.